DestVI deconvolution yields a proportion for every cell type at every spot, stored in columns such as `prop_T_cell` and `prop_Tumor`. To reduce these to a single label per spot, the Bio-Research plugin's scvi-tools skill (anthropics/knowledge-work-plugins) selects the column with the largest value in each row using `idxmax(axis=1)`. Because that returns a column name, the `prop_` prefix is removed afterwards. The resulting label is saved as `adata_spatial.obs['dominant_type']`.

```python
prop_cols = [f'prop_{ct}' for ct in cell_types]
adata_spatial.obs['dominant_type'] = adata_spatial.obs[prop_cols].idxmax(axis=1)
adata_spatial.obs['dominant_type'] = adata_spatial.obs['dominant_type'].str.replace('prop_', '')
```